**I ran the packaging script on my skill, it printed some errors, and there's no .skill file anywhere. Did I miss where it was saved?**

If those were validation errors, nothing was saved. The `package_skill.py` script from the skill-creator skill in Anthropic's anthropics/financial-services repository validates a skill before packaging it, and on a failed validation it reports the errors and exits without creating a package. The reported problems come from its checks on YAML frontmatter, naming conventions and directory structure, the description, and file organization and resource references. Fix the validation errors, then run the packaging command again:

```bash
scripts/package_skill.py <path/to/skill-folder>
```